A developer at a logistics startup runs a route-planning agent on her own infrastructure using the `ant` CLI worker. She attached saved driver preferences when creating the session, but the expected directory under `/mnt/memory/` is missing. The preferences are in a Claude Managed Agents memory store (public beta), a collection of text documents that persists across sessions, and the choice of worker is the cause: the `ant` CLI worker does not mount stores.

On a `self_hosted` environment, download and sync are handled by the SDK worker, `EnvironmentWorker`, which is available in Python, TypeScript and Go. It downloads each attached store to `/mnt/memory/<store-name>/` and reconciles that local copy with the store on an interval. Running `EnvironmentWorker` in one of those three languages is the way to give her agent the files.